# Worked example: lowering the cost of a data-analysis agent on the Claude API

A team runs an agent that answers questions about data files and writes analysis code. It has several hundred tool definitions attached, including a GitHub MCP server's toolset.

**Profile.** A developer opens Claude Code and runs the first command of the Claude API skill, which shows where tokens go and applies cost levers in order, beginning with caching:

```text
/claude-api cost-optimize
```

**Data files.** The team routes them through code execution. In Anthropic's 25-question data task, this answered all 25 correctly, compared with 7 before. It was also faster and 92% cheaper. Prompt caching was off in that measurement, so the team measures its own saving.

**Tools and context.** Tool search is the next candidate. Anthropic measured a 45% saving with 500 tool definitions attached and 20% from deferring a GitHub MCP server's toolset, with no quality cost for tools a task never needs. The team also trims unneeded input, which took a further 21% to 26% off a small triage agent's bill in Anthropic's tests without changing latency.

**Output cap.** The team tests raising `max_tokens`, the cap on output, and budgets no saving from it. At 64,000, Anthropic saw no rise in cost per solved task. The quality result varied: up to 57 points more tasks solved on one coding benchmark, and no improvement on another.

**Search.** With these changes measured, the developer moves to the directory containing the team's evaluation and starts the search for a cheaper configuration:

```text
/claude-api hillclimb
```